**Which Claude Desktop releases shipped Claude Code 2.1.326**

An administrator who needs to match Claude Code 2.1.326 to a desktop release can point to two of them from November 2026. That version came bundled with Claude Desktop v6.6395.0, dated 2026-11-17, and again with v6.6395.1, dated 2026-11-18. SSH host launcher contracts 1 (sessions) and 2 (plugin commands) were listed for both. People who moved from the first to the second had nothing new to learn, because v6.6395.1 reported no user-facing changes.